A thesis-writing assistant serves students who work for an hour, disappear for a week, then return to their datasets. The developer has written a background job that pings the sandbox every few minutes for fear that idle files will vanish.

With the code execution tool on the Claude API, that job isn't needed. After about 5 minutes of inactivity a container is checkpointed. Sending a request with the container's ID restores it, provided the request falls inside the 30-day window. The ID comes from the response's top-level `container` object and goes back in the `container` request parameter.

The firm boundary is that containers expire 30 days after creation, so the count starts when the container is made. A student returning after one week gets the container restored. One returning 31 days after creation needs a new container, obtained by sending the request without the `container` parameter.